**Q: Space Grotesk seems like a nicely distinctive font. Why would a design prompt for Claude Opus 4.5 single it out?**

The issue is repetition across generations. Anthropic's sample `<frontend_aesthetics>` system prompt snippet tells Claude that it leans toward generic, "on distribution" outputs, and it cites Space Grotesk as one of the common choices Claude still converges on from one generation to the next. The remedy it asks for is variety: different fonts, different aesthetics, a mix of light and dark themes, and unexpected decisions that feel designed for the particular context. The snippet ends this way:

```text
Interpret creatively and make unexpected choices that feel genuinely designed for the
context. Vary between light and dark themes, different fonts, different aesthetics. You
still tend to converge on common choices (Space Grotesk, for example) across
generations. Avoid this: it is critical that you think outside the box!
```